**Why a successful connection doesn't guarantee that Claude for Outlook works**

Claude Sonnet 4.6 is sufficient for the Claude for M365 add-in to complete its connection, yet Outlook doesn't support it: Outlook needs Claude Opus 4.7 or later, or Claude Sonnet 5 or later. A user can therefore connect and still see Outlook messages fail. Anyone typing a model ID for Outlook should pick one that meets two conditions, support in Outlook and availability on the organization's gateway. A supported model appears as the example on Outlook's "Enter model name" screen.